**Missing wait tool in the middle of a thread**

You discover several turns into a Claude Messages API message thread that the async wait tool was never declared. Sending `tools` on the next turn isn't possible, because all requests after the first are continue requests and can't carry it. The remedy is a replay of the conversation with the wait tool declared, dropping `thinking` blocks on the models where the changed `tools` calls for that. The replay goes in a new create request, the kind that starts a thread.